**Q: I assumed `page` was a page number, so I was about to send `page=2` when listing roles. Is that right?**

No, `page` isn't a number. On the Claude API's List RBAC Roles endpoint (`GET /v1/organizations/rbac_roles`, Claude Enterprise organizations only), the optional `page` query parameter takes the `next_page` token from the previous response. That token is an opaque cursor, so pass it back unchanged. `next_page` is either a string or null, and the boolean `has_more` tells you whether more results exist beyond the current page.

If a response has `"has_more": true` and `"next_page": "eyJjdXJzb3IiOiAicmJhY19yb2xlXzAxIn0"`, the next request is:

```bash
curl "https://api.anthropic.com/v1/organizations/rbac_roles?page=eyJjdXJzb3IiOiAicmJhY19yb2xlXzAxIn0" \
    -H 'anthropic-version: 2026-10-21' \
    -H "Authorization: Bearer $ANTHROPIC_API_KEY"
```